An AV administrator for a chain of coworking spaces wants the room wallpapers grouped by city, and his app must create those groups, look them up, edit them and drop one when a site closes. According to the granular OAuth scopes reference in the Zoom plugin for Claude (anthropics/knowledge-work-plugins), Zoom Rooms Background Image Library Folders have their own scopes, separate from the scopes for the library's content:

```
zoom_rooms:read:background_library_folder:admin
zoom_rooms:write:background_library_folder:admin
zoom_rooms:update:background_library_folder:admin
zoom_rooms:delete:background_library_folder:admin
```

The `read` scope goes with getting a folder or listing folders, `write` with adding one, `update` with updating one and `delete` with deleting one. A scope is the permission string that the reference pairs with an endpoint, and these four are listed only with the `:admin` ending. Since his app performs every folder operation, he requests all four.